Why would one developer's email address show up twice in a single day of Claude Code Analytics API results? Perhaps three sessions ran locally and two ran remotely, so one entry has `is_remote` set to `false` with `num_sessions` of 3, and another has `true` with 2. These entries are not duplicates to discard; summing them gives the daily figure of 5 sessions. The split happens because every record holds metrics for one combination of dimension values, so an actor (a user or API key) may own several.